**Compliance API local session endpoints**

The local session endpoints of the Compliance API return records of Cowork and Claude Code sessions that run on users' machines. They launched on August 11, 2026, in beta for Claude Enterprise organizations, and left beta for these two products on August 26, 2026. In the order shown, the three routes list sessions across the organization, retrieve one session's metadata, and return that session's transcript:

```
GET /v1/compliance/apps/sessions/local
GET /v1/compliance/apps/sessions/local/{session_id}
GET /v1/compliance/apps/sessions/local/{session_id}/messages
```